**Q: Our design doc pairs Claude Mythos 5 with programmatic tool calling, but we have to stay on Claude Platform on AWS. What do I swap in?**

Pick from the Fable, Opus, Sonnet, or Haiku entries, because Claude Platform on AWS lists no Claude Mythos model for programmatic tool calling, the feature where Claude calls your tools from code in a code execution container. Through the Messages API on that platform, your choices are Claude Fable 5.2, 5.1, or 5; Claude Opus 5.6, 5.5, 5, 4.8, 4.7, 4.6, or 4.5; Claude Sonnet 5.6, 5.5, 5, or 4.6; and Claude Haiku 5.5. Haiku 5.5 is the only Haiku model on the list. Whichever model you choose, the request needs the code execution tool at `code_execution_20260120` or later.